Ken teaches high school chemistry and co-chairs the science fair committee, which coordinates in Slack. With a meeting in an hour, he needed to know what had been discussed, what had been settled and what was still being argued over.

The `summarize-channel` command, from the partner-built Slack plugin in Anthropic's anthropics/knowledge-work-plugins repository on GitHub, sets out what such a recap contains. It asks Claude for a concise summary organized by topic or theme, with four elements:

- an overview of the main topics discussed
- key decisions or action items mentioned
- notable announcements or updates
- active threads and their conclusions, if any

For Ken, talk about judging, the venue and student sign-ups would be sorted by subject. Decisions and action items would be called out, and he could see which threads had reached a conclusion before walking into the meeting.